**Two Java tools, one request to Claude Opus 5.6. Do I collect them into a list and hand that to the runner separately?**

For the beta tool runner in Java, chain one `.addTool(...)` call per `BetaRunnableTool` on the request builder. Use the beta `MessageCreateParams` from `com.anthropic.models.beta.messages`. `BetaRunnableTool` and `BetaToolRunner` come from `com.anthropic.helpers`, and `AnthropicOkHttpClient.fromEnv()` creates the client.

```java
AnthropicClient client = AnthropicOkHttpClient.fromEnv();

BetaToolRunner runner = client.beta()
    .messages()
    .toolRunner(MessageCreateParams.builder()
        .model(Model.CLAUDE_OPUS_5_6)
        .maxTokens(1024)
        .addUserMessage("What's the weather in Lisbon? And what's 8 + 34?")
        .addTool(getWeather)
        .addTool(calculateSum)
        .build());
```

Here `getWeather` and `calculateSum` are `BetaRunnableTool` objects you built earlier. The model, token limit, user message and tools all sit on the same builder, and the built params are what you pass to `toolRunner`.